**Dispatching calls yourself between a browser and a desktop**

Forgoing the tool runner means taking over its routing. For each call Claude returns, read the call's `toolset_name` and compare it with the name on each of your two instances: `toolset_name` in Python, `toolsetName` in TypeScript. The instance that matches is the one that answers, through `tool_result` in Python or `toolResult` in TypeScript. This procedure applies to requests that combine the browser toolset and the computer toolset, both in beta in Claude's Python and TypeScript SDKs.